Granting a Google Cloud caller the right to work with Safety Cases gives it that right in all workspaces at once, so the grant should go to as few callers as the work requires. On Claude Models on Google Cloud (Anthropic managed), the beta Safety Cases API requires the IAM permissions for Safety Cases, the cases Anthropic sends for a team to investigate and answer. Those permissions come as part of `roles/claude.admin`.